Minutes before a client call, a consultant on a train spots a typo in a heading and a wrong figure in a pricing table. His trackpad is acting up, and he worries that pressing Escape will throw away whatever he types.

Claude Slides, the deck template for Claude artifacts on all plans, lets him fix both by keyboard. He presses Tab until he reaches the slide, Return to go into it, and Tab to reach the heading's text box. Return starts editing, with the cursor at the end of the text. After typing, he presses Escape or Tab to finish, and the change is kept. The table behaves differently: Tab and Return move between cells, so he finishes with Escape or Cmd+Return. On Windows, Enter stands in for Return and Ctrl+Enter finishes a table.